Higgsfield AI is an AI creative production platform aimed at marketing teams, agencies, and filmmakers. Its Claude Marketplace listing carries the label "Powered by Claude" and describes the product's job as turning creative briefs into videos, images, and ads for creators and marketing teams. The listing places it in the category "AI creative production platform."